# Questions and answers: the Claude for Government Admin Console

**Can an administrator get help inside the console?**
Yes. Release 2026.12.07.1 added **Ask Claude** to the Admin Console. Administrators can put questions to Claude about settings, members, usage, and credits, and can have it draft a support case.

**How do I find the people who joined most recently?**
Sort the organization's **Users** page by **Newest**. That sort and each member's **Joined** date were added in 2026.12.07.1. For a trend instead of a list, the organization's **Analytics** page gained a **New members** count with a daily chart in that release.

**Do I lose what I typed when my session expires?**
Use **Sign in again** in the expired-session message, an option introduced in 2026.12.07.1. Sign-in opens in a new tab, which leaves the page and its typed content in place.

**Why did my Admin Console tabs reload by themselves?**
Release 2026.12.07.1 changed open tabs to reload after a different account signs in on the same browser.

**The list of directory groups is long. Is there a faster way through it?**
Release 2026.12.16.1 added a search box to long dropdowns of directory groups and seat tiers. The groups and tiers that your organization uses are listed first.

**Where are the seat tiers that we have no seats on?**
On the **Tiers** page, a switch below the list shows them. It was part of the same 2026.12.16.1 improvement.